**Keeping compaction blocks across turns in Rust**

Compaction blocks disappear from a conversation if a Rust program saves only the reply's text between Claude API calls. This happens when the assistant turn is rebuilt from `message.text()` while using beta compaction (`compact-2026-01-12`) in the `anthropic` crate. To carry the blocks forward, append the entire response rather than a string taken from it. The call that does this is `params.add_message(message)`, and the next user turn can be chained after it:

```rust
params = params
    .add_message(message)
    .add_message(BetaMessageParam::user("Continue."));
```